**Q: Sections of the interview guide in the job-post-builder skill? Just the outline.**

The interview guide reference in job-post-builder, a skill in Anthropic's small-business plugin, recommends a document with five sections in this order:

1. **Role Summary**, one paragraph on what the company is hiring for and why.
2. **Interview Stage Map**, a table of who interviews at each stage and what they assess.
3. **Competency Question Bank**, behavioral questions and follow-up probes for each competency.
4. **Scoring Rubric**, a 1–5 scale with written descriptions of what a 1, 3 and 5 look like.
5. **Debrief Guide**, short instructions for running the post-interview discussion.